**Compartment ID: Console location and API field**

A Claude workspace's compartment ID names that workspace in a workspace-limited AWS KMS key policy for Anthropic's customer-managed encryption keys (CMEK). It can be obtained in two ways. In the Claude Console, go to the Data retention page (https://platform.claude.com/data-controls/retention), pick the workspace in the dropdown menu at the top, and copy **Compartment ID** under **Encryption key**. The Get Workspace endpoint also returns it, as `compartment_id`.